**Two places to say which issuers a workspace trusts**

Before Claude can connect an organization's users to an MCP server without individual OAuth consent screens, the customer's workspace in the connector's product has to trust an issuer of signed identity assertions. The customer's administrator handles this. One path goes through the product's own admin settings. The other begins in Claude, is the one recommended, and is called express admin setup. Both register trusted issuers for Enterprise Managed Auth, which organizations on Claude's Team or Enterprise plan can use.